# How to deny a tool call or add a rule from a permission callback (Python Agent SDK)

In the Python Agent SDK, the `can_use_tool` callback stands in for the interactive permission prompt. It receives the tool name, the tool's input and a `ToolPermissionContext`, and it returns an allow or a deny result. Calls already approved by an `allowed_tools` entry, a settings allow rule or the permission mode run without reaching it.

**To refuse a call,** return `PermissionResultDeny`. Leave `behavior` alone, since it defaults to `"deny"` and must have that value. Put the reason for the denial in `message`, which is an empty string by default. Set `interrupt=True` when the current execution should be interrupted; the default is `False`.

**To allow a call and add a rule,** attach a `PermissionUpdate` to `PermissionResultAllow`. An add, replace or remove operation on rules uses two fields: `rules`, a list of `PermissionRuleValue`, and `behavior`, which is `"allow"`, `"deny"` or `"ask"`. Every `PermissionRuleValue` needs a `tool_name`, and `rule_content` can be skipped because it defaults to `None`.

```python
async def check_tool(tool_name, input_data, context):
    if context.blocked_path:
        return PermissionResultDeny(
            message=f"{context.blocked_path} is off limits",
            interrupt=True,
        )
    return PermissionResultAllow(
        updated_permissions=[
            PermissionUpdate(
                type="addRules",
                rules=[PermissionRuleValue(tool_name=tool_name)],
                behavior="allow",
                destination="session",
            )
        ]
    )
```

The update above leaves `mode` and `directories` at their `None` defaults. `mode` takes a `PermissionMode` for `setMode`, and `directories` takes a list of strings for the operations that add or remove directories.

When `context.auto_mode_unchecked` is `True` (Python Agent SDK 0.2.194 or later), an allow result covers only that call, and Claude Code drops any `updated_permissions`.